**Q: Porting legacy completions calls for `anthropic` 1.x (Python). Can a migration script pick the model for me?**

It shouldn't. Porting is mandatory: `completions.create` and the prompt constants `HUMAN_PROMPT` and `AI_PROMPT` all break on version 1.x of the `anthropic` Python SDK, and the Messages API takes their place. Code that uses any of the three has to move over.

Choosing the model for a ported call is a different kind of task. It belongs to the project owner, call by call. Whoever or whatever performs the port should surface the model choice for each call in the upgrade report, so the owner sees it and decides.